WG Member status in the Model Context Protocol (MCP) Governance Working Group has four requirements. A candidate needs sustained participation over 3 months and meaningful contributions, which for this group means governance doc drafting, reviews or discussion facilitation. An existing WG Member or Lead must nominate the candidate, and Leads, Core Maintainers and Lead Maintainers must raise no objection within 7 days.